"Create a new task for reviewing the Q4 budget proposal" is an ordinary sentence that Claude can handle with a project management tool like Asana, Linear or Jira attached. Similar everyday wording covers drafting a reply to the latest message in a #marketing channel (communication tools include Slack and Gmail), checking a style guide in Notion, Google Drive or Confluence, and listing recent transactions over $1,000 (business tools include Stripe, PayPal and HubSpot). These requests work because Claude takes connected tools into account when it answers, after they have been linked through connectors.